An architect at a multi-tenant hosting company runs hundreds of short-lived Model Context Protocol (MCP) servers behind a central authentication service. Getting each backend to add a pointer to its authorization details in rejection responses is proving hard, and he asks whether it can be skipped.

SEP-985, an MCP proposal created on 2025-07-16 that reached Final status, addressed this setup. Under it, servers are not required to emit the `WWW-Authenticate` header if that is infeasible. Clients then fall back to `/.well-known/oauth-protected-resource` for protected resource metadata, the document giving the authorization server URL.

Sending the header was still encouraged (servers SHOULD return it) because it reduces client complexity and enables future extensibility. One example is incremental authorization, where a tool request needing additional scopes receives a challenge indicating them. Since a Final SEP is a historical record, he should verify against the current MCP specification.